**The biggest lever when compaction happens often**

An agent that researches one question across hundreds of thousands of tokens can go through server-side compaction repeatedly, with earlier history condensed and then trimmed away. The question itself has to carry across each of those boundaries. The Claude Cookbook agentic search harness for the Messages API ranks one measure above all others at high compaction frequency: writing the user's original question into the compaction prompt.